**Q: I tried `Citations: true` on my Go search result and it won't build. How is citing actually switched on for retrieved passages sent to Claude?**

You're on the right field, but it takes a struct. In the Anthropic Go SDK, citations are enabled on the search result block itself: the `Citations` field of `anthropic.SearchResultBlockParam` is an `anthropic.CitationsConfigParam`, and you set its `Enabled` to `anthropic.Bool(true)`.

```go
anthropic.SearchResultBlockParam{
    Source:    "https://docs.example.com/exports",
    Title:     "Exporting data",
    Content:   []anthropic.TextBlockParam{{Text: "Exports are available as CSV files."}},
    Citations: anthropic.CitationsConfigParam{Enabled: anthropic.Bool(true)},
}
```

That struct is the Go form of the Claude API's `search_result` block, which carries text your application retrieved. On the way back, the cited text appears in the `Citations` field of each `TextBlock` in the response.